**Q: I've run /login three times and Claude Code still gives me "401 Invalid authentication credentials". I have a subscription! I did set an API key in my shell months ago, if that matters.**

It may well matter. Run `/status` and look for an `API key` row. If it is there and isn't marked as not in use, an approved `ANTHROPIC_API_KEY` is the active credential. It takes precedence over your login, so `/login` doesn't replace it.

To keep using a key, rotate it in the Claude Console. To fall back to your subscription, remove the variable:

```bash
unset ANTHROPIC_API_KEY
```

In PowerShell, the equivalent command is:

```powershell
Remove-Item Env:ANTHROPIC_API_KEY
```